Three situations can arise when Claude asks to pause for slow work on the Claude Messages API. If no job is in progress, the request gets an instant reply. If Claude called a second tool in the same response, every call gets an instant reply, since stalling would postpone that tool's first result. Only a lone request with a job in progress is left open, until a job completes or the time limit expires, and its answer then shares a message with the late results. This is how Anthropic's example Python async tool loop treats the `wait` tool.